A support-operations lead notices that her ticket-triage tests score lower in the afternoon than in the early morning, with the same model and the same tickets.

One candidate cause appears in the audit checklist of Anthropic's eval-audit-and-sweep skill, from the "Picking the Right Model" workshop. It tells Claude to check whether the harness, the code that runs and records each trial, retries on rate-limit and overloaded responses. Transient errors that are not retried show up as spurious failures, and they can make one model, or one time of day, look systematically worse than another.

Retrying has a side effect on timing, which the checklist also covers. The retry count should be recorded per trial, so that retries can be excluded from latency metrics.